WorkQueueStats is a Claude Managed Agents (beta) operation for self-hosted environments. It reports on the environment's work queue, covering the queue depth, pending items and workers. Requests authenticate with the `x-api-key` header.

```
GET /v1/environments/{environment_id}/work/stats
```

In the Python and TypeScript SDKs, the corresponding method is `client.beta.environments.work.stats`.